# Citation tags in the privacy-legal dsar-response skill, compared

The `dsar-response` skill in anthropics/claude-for-legal drafts replies to data subject requests, and it tells Claude to tag every legal citation by where it came from. Citations drawn from model knowledge get one of three tiers; the others carry a tag naming their origin.

| Tag | Applies to | Verification |
|---|---|---|
| `[settled]` | Stable, well-known statutory and regulatory references unlikely to have changed | Still verify before filing, at lower priority |
| `[verify]` | Real model-knowledge citations such as implementing regulations, agency guidance, case holdings, thresholds, effective dates and post-2023 amendments | Should be verified |
| `[verify-pinpoint]` | Subsection letters, volume/page numbers, paragraph numbers, regulatory subpart references | Always verify against a primary source |
| `[Westlaw]`, `[issuing authority site]` or the MCP tool name | Citations retrieved by a tool | Tag is kept |
| `[web search — verify]` | Citations found by web search | Tag is kept |
| `[user provided]` | Citations supplied by the user | Tag is kept |

The skill's examples of `[settled]` references are GDPR Art. 33, CCPA § 1798.100, FTC Act § 5 and the 45-day CCPA response window under § 1798.130(a)(2). The last carries a qualifier: it is listed "as a concept". At the other end of the scale, the skill describes pinpoint citations as carrying the highest fabrication risk, which is why their check against a primary source has no exception.

One blanket "verify" label would be simpler, and the skill rejects it on purpose. Its reasoning is that tiering surfaces the real verification work, since "a reader who verifies everything verifies nothing." For the same output, Claude is instructed never to strip or collapse any of the tags.